Guessing the client from keywords in each conversation is how a video post-production shop currently sorts its claude.ai chats by job, and the guesses are often wrong.

Chat tags replace the guessing. In eligible Claude Enterprise organizations, users can set tags, such as a cost code, on a chat that isn't in a project; local and remote sessions can be tagged as well. The Compliance API returns a chat's tags from both List chats and Get chat messages, as an object that maps each key to its current value:

```json
{"tags": {"cost_code": "CC-4410"}}
```

`tags` is never `null`, and an untagged chat has `{}`, so Python code can look up a key without a null check:

```python
code = chat["tags"].get("cost_code")
```

Because List chats already carries the object, the sorter doesn't need to fetch any messages.